Noor is building a debugging view for her robotics company's support team. When someone opens a run, a side panel should show its separate strands, and clicking one should bring up that strand alone.

Anthropic's beta API calls these session threads and provides two read endpoints for them, both under the session's path. List Session Threads returns the threads of a session, and Get Session Thread retrieves one:

```http
GET /anthropic/v1/sessions/{session_id}/threads
GET /anthropic/v1/sessions/{session_id}/threads/{thread_id}
```

Both use `GET`. The list call needs only the `session_id` in its path, so Noor uses it to fill the side panel when a session is opened. The second call needs the `session_id` and the `thread_id` together, so her click handler has to keep both values to build the request.